**Usage counts and hours saved are easy. How does Anthropic suggest measuring whether an AI pilot helped the science, and whether people liked the tool?**

Two of the five metric dimensions in Anthropic's "Enterprise AI Transformation Guide for Life Sciences" cover those questions. Scientific and regulatory impact tracks outcomes such as faster discovery timelines, improved trial recruitment and retention, earlier safety-signal detection and higher-quality submissions. Satisfaction scores capture the user experience through Net Promoter Scores, task difficulty ratings and willingness to recommend the tool. The guide advises agreeing on these metrics with stakeholders before the pilot launches, together with those for adoption, efficiency and quality.